A tooling developer wants his setup script to print a to-do list when Anthropic's checks on a company bucket don't pass, rather than a single line of failure text.

The Claude API's beta External Storage feature supplies that list. The error `storage_verification_failed` (HTTP 400) means the request changed nothing, and its details object is `BetaStorageVerificationFailedErrorDetails`:

```
error_code: "storage_verification_failed"
failed_checks: array of BetaExternalStorageFailedCheck
field: optional string or null
```

`failed_checks` has one entry for each check that failed. Every entry gives `check`, a name such as `versioning`; `message`, which says what failed and how to fix it; and `role`, the part of the access grant concerned, or `null`.

`field` names the request field at fault and is sent when the refused request is a Workspace's create or update. The script must tolerate its being absent or null.